Working on a PowerPoint deck through Claude takes both access to presentation tools and guidance on which tool fits a given request. The Claude marketplace lists a plugin that packages the two together: the auxi connector supplies the link to auxi, and a bundled skill teaches Claude how to match each request to the right tool. That plugin is called Auxi, and most of its tools need the auxi add-in to be running in PowerPoint.